**What statuses can a todo have?**

*Writing a status badge for Claude's todos in an Agent SDK app. What states do I need to handle, and can items disappear?*

Plan for four stages. In a Claude Agent SDK session with the task-tracking tools (default on Claude Opus 4.7, Claude Sonnet 4.6, Claude Haiku 4.5 and earlier models, opt-in on others), a todo starts as `pending` when Claude identifies the task. It moves to `in_progress` once Claude begins working on it, and Claude marks it completed after the task finishes successfully. Items can also go away: if Claude decides a todo is no longer needed, it issues a `TaskUpdate` call with `status: "deleted"`. Your display should handle that deletion alongside the three ordinary states.